**Q: When Claude's K-12 lesson plan skill produces several documents, how does it choose which ones are plain docs and which get a designed layout?**

It judges each document by what it needs rather than by its name. That rule comes from `rendering/claude-artifact.md` in the `k12-lesson-plan-creation` skill of anthropics/k12-teacher-skills, where every document in `lesson.json` (the lesson's content file) becomes either a Claude Doc or Design pages on the lesson's canvas. A Claude Doc fits when exact format and style don't matter to the reader, as with notes, a prep sheet, or a plan an adult reads. Design pages are chosen as soon as element placement, spacing, font size or blank space matter, or when the document must print exactly as laid out, such as a worksheet students write on or a sheet an adult fills in by hand.